An admin who wants to know whether the old or the new session rule counted a specific chat won't find that answer in the reported data, and activity from before a switch isn't recounted under the new rule. Anthropic stated both limits on Nov 20, 2026, in its announcement that session counting for Chat and Cowork unified was changing in the Claude Enterprise Analytics API.